**Credentials and workspace for archiving a thread on Claude Platform on AWS**

An AWS access key ID, its secret and a session token stand in for the bearer API key when the example request archives a Managed Agents session thread (beta) on Claude Platform on AWS. The session token is sent through the `x-amz-security-token` header. The workspace is identified by a header too, `anthropic-workspace-id`, filled from `ANTHROPIC_AWS_WORKSPACE_ID`. With the key and secret, curl signs the Archive Session Thread call for the service `aws-external-anthropic`, using the scheme called AWS SigV4 and the option `--aws-sigv4`.